`?limit=` and `?page=` control paging on `GET /v1/organizations/external_storage`, the Admin API call that lists all of your organization's customer-owned buckets for Enterprise Frontier Safeguards (EFS, beta). The list runs newest first with 20 results per page, and `?limit=` can raise that to as many as 1,000. `?page=` takes the `next_page` value from the previous response.

```text
GET /v1/organizations/external_storage?limit=1000
GET /v1/organizations/external_storage?page=<next_page>
```